An intern on a university's IT team has called the endpoint that lists Claude chats and is scrolling through the output, puzzled. He can see that the conversations exist, but not one line of what anyone wrote appears.

Nothing is broken. In Anthropic's Compliance API, `GET /v1/compliance/apps/chats` lists chat metadata, and the `ChatListResponse` object is defined as metadata for listing chats, without messages. The list describes the conversations and leaves out their content.

Reading what was said takes a second request, aimed at one chat at a time:

```
GET /v1/compliance/apps/chats/{claude_chat_id}/messages
```

That call retrieves the message history and file metadata for the chat whose ID fills the `{claude_chat_id}` slot.